**You already maintain the intended Slack configuration**

If your team keeps its own record of how Claude should be set up in Slack and wants to know whether channels match it, a Claude Tag settings audit is not the recommended route. An audit with the Claude Tag API (beta, for Claude Enterprise organizations only) suits cases like unexplained behavior in a channel or an all-channel report. Comparing channels with configuration you keep is done by syncing settings from version control.